**Worked Example: A Departure and an Amendment Under MCP's SEP-2085**

Consider a hypothetical sequence of events in the Model Context Protocol (MCP) project under SEP-2085, the governance SEP created 2025-12-05.

One of two Lead Maintainers gives written notice that they are leaving. Succession starts at that notice. The remaining Lead Maintainer keeps governing and appoints a successor. No open election takes place: SEP-2085 considered one and rejected it, fearing disruption and delay during a critical transition. The design instead aims at a quick handover, with checks coming from the maintainer roles the project already has.

Soon afterward, a Core Maintainer thinks a governance rule should change. That person cannot file the amendment; only a Lead Maintainer can propose it, because SEP-2085 decided that letting every maintainer propose amendments could lead to instability. A Lead Maintainer agrees with the idea and submits the proposal in writing, with a rationale and the specific new language.

Someone asks for 30 days of discussion. SEP-2085 requires only a five-day minimum, having judged a 30-day period excessive for a project whose Core Maintainers meet bi-weekly. Once the comment period ends, the Core Maintainers hold a recorded vote, and the amendment needs a two-thirds majority of all of them.

SEP-2085 is Final and preserved as the design accepted at that time, so subsequent changes to MCP are not reflected in it.